**Q: At our firm we say "families" for clients. When Claude asks CAISey who holds a fund, the two words are interchangeable, aren't they?**

A: They are not, according to `ask-caisey.md` in Anthropic's Claude for Financial Advisors plugin. The file words the question this way, where `{fund}` is the fund's name as given, with its share class where one was given:

> Which of my clients hold a position in {fund}?

Claude is told to ask about "my clients" and never about "families". The stated reason is that CAISey, CAIS's assistant, has taken "families" as a question about the fund alone. This question names no household, and it opens its own thread.